# How to Run the Final Quality Check on a Task 2 Financial Model

Anthropic's GitHub repository anthropics/financial-services includes an equity-research skill named initiating-coverage. In Task 2 (Financial Modeling), Claude builds an Excel model, and Step 9, the Quality Check, verifies its integrity with ten items:

1. Test the formulas by spot-checking calculations.
2. Change an assumption and confirm that the model updates correctly.
3. Test scenario switching. The model carries Bull, Base and Bear cases.
4. Verify the color coding: blue for hardcoded inputs, black for formulas and calculations, green for links to other sheets.
5. Confirm that the balance sheet balances for all years, meaning total assets equal total liabilities plus equity.
6. Verify that there are no circular references. Excel will flag them.
7. Look for hardcoded numbers in the projections.
8. Verify that all cross-sheet links work.
9. Test that revenue totals tie across all tabs.
10. Review formatting and presentation.

Several of these items test the skill's model-integrity standards directly. Those standards require formulas that link properly across sheets, no circular references, a balance sheet that balances in every year, and scenario switching that works properly. They also forbid hardcoded numbers in projections, with one stated exception: the Assumptions tab. When working through item 7, a typed-in number in the Assumptions tab is acceptable, while one in a projection elsewhere is a defect.

The workbook is saved under this naming convention:

```
[Company]_Financial_Model_[Date].xlsx
```

The skill illustrates the pattern with this example:

```
Tesla_Financial_Model_2024-10-27.xlsx
```